`ma-diligence-columns.md` is a reference file in the tabular-review skill of the corporate-legal (Corporate Counsel) plugin, part of Anthropic's claude-for-legal GitHub repository. Its full path is `corporate-legal/skills/tabular-review/references/ma-diligence-columns.md`. The file defines a schema named "M&A Diligence — Standard", the default set of columns for a buy-side review of an acquisition target's contracts. It describes itself as "a starting point, not a checklist": reviewers add or cut columns to suit the deal, since the purchase agreement's reps and the request list drive what actually matters.